**List Message Batches (Claude API)**

List Message Batches is the Claude API endpoint that lists all Message Batches within a Workspace. A Message Batch is a batch of Message creation requests sent together. The endpoint uses the `GET` method, and its path contains no batch identifier:

```
GET /v1/messages/batches
```

The order of the list depends on when each batch was created: the most recently created batches are returned first. The same path, called with `POST` instead of `GET`, is the Create a Message Batch endpoint.